An engineer feeding lease summaries into a database keeps writing patches to cut off text that appears before and after the summary itself. He needs a clear start and end marker.

The Claude Cookbook guide "Summarization with Claude" solves this by pairing XML tags with a stop sequence, which is a string that ends generation on the Claude API. The prompt asks Claude to wrap its entire summary in `<summary></summary>` tags, so anything before the opening tag can be stripped. The closing tag serves as the stop sequence, so Claude stops once the summary is complete. The guide reuses this pattern throughout. In the Anthropic Python SDK, with `text` holding the document:

```python
prompt = f"""Summarize the following text in bullet points. Focus on the main ideas and key details:
{text}
Wrap your entire summary in <summary></summary> tags.
"""
response = client.messages.create(
    model="claude-sonnet-5-5",
    max_tokens=8192,
    messages=[{"role": "user", "content": prompt}],
    stop_sequences=["</summary>"],
)
```